**Briefing: joining, recording and sharing failures in the Zoom Windows Meeting SDK**

*For teams building recorders or meeting bots. Based on the SDK v6.7.2.26830 troubleshooting checklist in the partner-built Zoom plugin, `anthropics/knowledge-work-plugins`.*

**Getting into the meeting.** A missing or incorrect password produces `MEETING_FAIL_PASSWORD_ERR`. An invalid meeting number produces `MEETING_FAIL_MEETING_NOT_EXIST`, and the check is that the number has 10-11 digits.

**Getting video.** When the application has joined but receives no frames, the checklist says to call `StartRawRecording()` and `Subscribe()` after joining. `SDKERR_VIDEO_NOTREADY` (11) reports that the video service is not ready.

**Recording.** `SDKERR_NORECORDINGINPROCESS` (9) means nothing is being recorded. `SDKERR_TRANSCODER_NOFOUND` (10) means the transcoder module is missing. With `SDKERR_NEED_USER_CONFIRM_RECORD_DISCLAIMER` (28), the recording disclaimer still has to be processed.

**Hardware.** Codes 16 and 17, `SDKERR_NO_AUDIODEVICE_ISFOUND` and `SDKERR_NO_VIDEODEVICE_ISFOUND`, report that no audio or video device was found. `SDKERR_HARDWARE_NOT_MEET_FOR_VB` (27) appears when the computer falls below the minimum requirements for virtual background.

**Sharing.** Three similar names need care. `SDKERR_MEETING_NOT_SHARE_SENDER` (21) says the current user is not the presenter, `SDKERR_MEETING_YOU_HAVE_NO_SHARE` (22) says no sharing exists, and `SDKERR_NO_SHARE_DATA` (29) says the share provides no raw data. Subscribing to one's own stream is refused with `SDKERR_SHARE_CANNOT_SUBSCRIBE_MYSELF` (30). Incorrect `ViewType` parameters return `SDKERR_MEETING_VIEWTYPE_PARAMETER_IS_WRONG` (23), and disabled annotation returns `SDKERR_MEETING_ANNOTATION_IS_OFF` (24).